# Runbook Review: Lifecycle Notes for the Claude Slack App on Enterprise Grid

A Slack admin drafted these notes for the Claude app, which their company uses for Claude Tag. The Grid is connected to Claude. Review comments follow each line.

> "After install, remove Claude from the channels it was placed in."

Delete this step. Installing adds Claude to no channel. It reads and posts only in direct messages and in channels it has been added to.

> "Uninstalling from a workspace erases everything Claude produced."

Split this in two. When the app was installed on an individual workspace and no org-wide installation includes that workspace, uninstalling there removes the app and deletes the workspace's Claude data on Anthropic's side, just as disconnecting the workspace from the Claude console does. Messages, canvases and files that Claude posted stay in Slack under the workspace's retention settings.

> "Uninstalling always stops Claude in that workspace."

This fails when an org-wide installation also includes the workspace. Claude then keeps working there, and the data might not be deleted. Add both branches: for deletion, a Slack Org Owner or Org Admin removes the workspace from the org-wide installation first, and the uninstall follows; to keep the data, the workspace's own installation stays in place.

> "To wipe the data for the whole grid, remove the org-wide installation."

Removal alone deletes nothing, whether the org-wide installation is removed from the entire grid or from one of its workspaces. Rewrite the step so that an Owner of the Claude organization disconnects the Grid in its Claude Tag settings, which is what deletes the data.